**`${file:/secrets/...}` versus environment variables in Claude apps gateway's `gateway.yaml`**

`${file:/secrets/...}` references are what `gateway.yaml` uses on GKE, where the Secret Manager CSI driver mounts Claude apps gateway's secrets as files. Cloud Run can't mount several secrets into one directory, so there only `gateway.yaml` is mounted as a file and the other three secrets arrive as environment variables.

| Field | GKE | Cloud Run |
| - | - | - |
| `session.jwt_secret` | `${file:/secrets/jwt-secret}` | `${GATEWAY_JWT_SECRET}` |
| `oidc.client_secret` | `${file:/secrets/oidc-client-secret}` | `${OIDC_CLIENT_SECRET}` |
| `store.postgres_url` | `${file:/secrets/postgres-url}` | `${GATEWAY_POSTGRES_URL}` |